Two asynchronous requests to the same Claude model can pay per-token rates that differ fivefold. A 90,000-token prompt is within the 100,000-token limit and pays $0.05 input and $0.25 output per million tokens. A 120,000-token prompt is over it and pays $0.25 input and $1.25 output per million tokens, even if part of that prompt is read from the prompt cache, because cached tokens count toward the length. This split by prompt length is how the Batch API prices Claude Haiku 5.5.